Clear sections, specific numbers and a final recommendation are what the chief of staff agent in anthropics/claude-cookbooks asks Claude to deliver when analyzing the financial impact of a decision on budget, burn rate and runway. These formatting requirements come at the end of a slash command defined in that Claude Agent SDK example, the command named `budget-impact`.